Family-history sessions run long, so a genealogy assistant on Claude Fable 5.1 has the Claude API summarize early messages and leaves the latest exchange intact. Its developer searches the summary response for some sign that the reasoning in that exchange is still usable and finds none.

The response to a compaction request (beta, header `compact-2026-09-04`) never reports on kept thinking. The answer comes from the first request after the swap. Send the compaction block, the kept turn and a new `user` message, with `thinking.block_binding.prefix_mismatch_behavior` set to `"error"` and the `thinking-binding-controls-2026-08-01` beta header added.

If that request returns 200 and `input_transformations` is empty, no thinking block was dropped or failed the prefix check, the test that compares thinking with the conversation that produced it. A 400 saying the block is bound to a different conversation means one failed.